Someone building a chess coaching tool wrote a small classifier that guesses how hard each position is and then assigns Claude a fixed number of tokens for reasoning. The guesses are often off, and the classifier needs constant tuning.

That manual allowance is extended thinking, the `budget_tokens` mode of earlier Claude models, and it is deprecated on Claude Opus 4.6. The mode to use on `claude-opus-4-6` is adaptive thinking, in which the model itself decides how much to think.

The developer still has a control: adaptive thinking is steered by the effort parameter, which defaults to `high` for Claude Opus 4.6 on the Claude API. For the coaching tool, this means retiring the classifier and its `budget_tokens` values, turning to adaptive thinking, and using effort to steer how much thinking Claude Opus 4.6 does.